Finding which valid Zoom Campaigns a deal registration can be associated with takes `GET /commerce/campaigns`, the Zoom Commerce API operation `getCampaigns`. A new registration for a partner is made with `POST /commerce/deal_registration` (singular path, `createDealReg`), while the partner's valid registrations are listed with `GET /commerce/deal_registrations` (plural path, `getAllDealRegs`). The Zoom plugin's Commerce reference in anthropics/knowledge-work-plugins groups these under the Deal Registration tag.